A developer building a recipe assistant has written a `while` loop that sends a request, looks for tool calls, runs them and resends everything. She wants to drop that code but still see each of Claude's replies before the next request goes out. The tool runner, a beta helper in Anthropic's Claude SDKs that drives the tool-calling loop, leaves room for this. Every iteration goes through the same four steps. The runner sends its current state to the Messages API. It yields the response message to the loop body. The loop body runs, and may read the message or change the runner's state. Once the body returns, the runner checks whether its message history was modified. In Python:

```python
for message in runner:
    print(message.stop_reason)
```

Here `runner` comes from `client.beta.messages.tool_runner(...)`, and the print runs before the next API call.